Writing a JSON Schema for inputs is part of defining your own tool in the Claude API, but that step disappears when you want Claude to run code in Anthropic's sandboxed container. A short declaration in the `tools` array is enough. With the Python SDK, given a `client` and a `messages` list, the request looks like this:

```python
tools = [{"type": "code_execution_20260120", "name": "code_execution"}]
response = client.messages.create(
    model="claude-opus-5-6", max_tokens=16000, messages=messages, tools=tools
)
```

The entry declares the code execution tool, whose type is `code_execution_20260120` and whose name is `code_execution`.